`"caching": {"type": "ephemeral", "ttl": "5m"}` on an `advisor_20260301` tool definition enables prompt caching of the advisor model's own transcript across calls within one conversation. It belongs to the Claude API's beta advisor tool and suits long agent loops. At two or fewer advisor calls per conversation, the cache write costs more than the reads save, so short tasks should leave it off. Break-even comes at roughly three calls and improves from there. In Python:

```python
tools = [
    {
        "type": "advisor_20260301",
        "name": "advisor",
        "model": "claude-opus-5-6",
        "caching": {"type": "ephemeral", "ttl": "5m"},
    }
]
```